A law firm's drafting assistant runs on Claude and has separate instruction packages for contracts and for client letters. A developer adds a third, described as helping with "any document work." It passes its own tests, but now contract requests go to the new package and the contract one sits unused.

In Agent Skills terms, this is a coexistence failure. An Agent Skill is a directory with a `SKILL.md` file, and its description influences which queries activate it. Coexistence evaluation asks whether adding a Skill degrades other Skills. The typical failure is the one the firm hit: a new Skill's description is too broad and steals triggers from existing Skills.

Testing the newcomer alone can't show this, so it should be evaluated alongside the existing Skills before approval. To fix the conflict, the developer can narrow the description or consolidate the overlapping Skills.